# Decision guide: change the request or call the account team?

Ways to lower a Claude API bill fall into two groups. Some are engineering choices in how requests are built and sent. Others are commercial and are not set by any request parameter.

**Is the saving something your code controls?** Prompt caching, output limits, effort and model choice are examples. These are the subject of the Claude Cookbook guide "Cost Optimization on the Claude API" (August 9, 2026), and you test them against your eval, the set of cases that measures pass rate.

**Can the workload tolerate more waiting?** Ask this before adopting the levers that most clearly exchange speed for savings:

| Lever | What it addresses | Where delay comes from |
|---|---|---|
| Batch API | Work that nobody is waiting on | Asynchronous queue with a 24-hour window |
| `tool_search` deferral with `defer_loading` | Many or heavy tool schemas | An added search step |
| Code execution | Tables and PDFs via the Files API | Round-trips to the sandbox |

When a user is waiting on the answer, skip the Batch API.

**Are you looking for a committed-use discount or a workspace spend limit?** Neither is controlled by a parameter on an API request. Both count as commercial pricing, which the Cookbook guide treats as out of scope, so its levers will not lead you to them.

**Is your steady-state spend material?** If your ongoing Claude API bill is significant, raise commercial pricing, committed-use discounts included, with your Anthropic account team.